`$.store.set` in a Claude Code mod changes only the key passed to it and leaves the other keys in `$.store` untouched. That matters because all local sessions on a machine that run the mod share the same store. When each item has a key of its own, sessions writing different keys don't overwrite one another. These two calls, made from two sessions, both survive:

```javascript
// Session A
await $.store.set('apples', 3)
// Session B
await $.store.set('pears', 5)
```

Two sessions that change the same key can still race.